BAMAgent, Balyasny Asset Management's internal agent platform, is described by Chief AI Officer Charlie Flanagan as the next step beyond the firm's chat platform. It does multi-step research and analysis that can run for hours or days, with agents working in parallel. It can build and maintain a company research package, prepare for an earnings or macro event, or turn new evidence into financial scenarios. The agent plans the work, uses approved internal systems, runs the analysis, checks its intermediate outputs, and returns a research artifact, model or decision-support package that a person can review.